**Using compaction `instructions` to protect specific details**

Custom `instructions` on the Claude API's `compact_20260112` compaction edit can name the details that a summary is at risk of losing. For a coding context, an example is:

```python
"instructions": "Focus on preserving code snippets, variable names, and technical decisions."
```

A research agent's version might ask for every quantitative figure and effect size together with its source. Because custom instructions completely replace the default summarization prompt instead of supplementing it, the developer also has to supply whatever overall framing the summary needs.